**Briefing: where sec-default's hold on permission verdicts ends**

The `sec-default` mod in Claude Code hooks the `tool.check` event so that a plugin a person installed cannot turn a deny or a named ask into something looser. It runs the chain of hooks as it is and, if the verdict may have been rewritten, runs it once more without the user tier, where a person's plugins sit. Administrators should know the edges of this guarantee.

*A held ask remains an ask.* Holding it does not change who answers. Whatever answers asks for the person answers this one, and that includes a classic `PermissionRequest` hook of theirs. The control for such hooks is `allowManagedHooksOnly`.

*The mod has to be seated.* In a session where sec-default is not seated, the hold does not apply.

*An allowing `PreToolUse` hook comes before it.* When a person's classic `PreToolUse` hook allows a call, the engine raises no ask at all. `tool.check` never runs and the host is not asked. Claude Code behaves the same way with no plugin loaded.

*A failure in the mod's own hook has a defined outcome.* If sec-default's `tool.check` hook fails, its `.catch` answers from the one run it can read. A verdict that none of the person's plugins rewrote stands, and a verdict they merely tightened counts among those. A verdict they rewrote is refused, as is a run that rejected. That refusal is phrased in sec-default's own words, since the rules and hooks were never consulted.